`unavailable`, as a `cache_miss_reason` type, is how cache diagnostics says it could not provide diagnostic information for a Claude Messages API request. One trigger is a very long conversation whose only change lies deep in the message list, past the comparison horizon, the limit on how far the API can locate a divergence. The request itself is unaffected: cache diagnostics works on a best-effort basis and never blocks or fails it.